Ingrid has just closed her best deal of the year with a regional hospital supplier. Two questions follow. At her next big target, who has a say in the purchase? And which other companies look like the one she just won?

The Lusha plugin for Claude, which draws on Lusha's business contacts database, covers both. For the first question it supports account research and buying groups: it maps decision makers and the buying committee, meaning the group of people involved in a purchase, at target accounts. For the second it offers lookalike prospecting, which finds companies and contacts similar to customers the user has already won.

Ingrid names the target account when she asks Claude about decision makers, and she names her won customer when she asks for lookalikes. The plugin's tools include `decision_makers_search`, `lookalike_companies` and `lookalike_contacts`.